The WeInc connector handles domain names from within a Claude chat in two ways. A user can ask whether a name is free and what it costs per year. A user who already owns a domain can connect it to a WeInc site: Claude supplies the one setting to change at the place where the domain was bought, then checks when the site is live there. Nothing is bought in the chat.